Yesterday's product demo ran long, and the solutions engineer who led it now has to send the prospect a follow-up with agreed next steps. She does not want to scroll through the full record of everything that was said. With the Claap plugin from the Claude marketplace, she can ask Claude what happened on the call. Claap's own example request is: "Summarise yesterday's demo with Contoso and list the next steps." To answer, Claude reads the AI summary that Claap produced for the call, not the whole transcript. Claap is the service that recorded the call and labelled its content, so the summary already exists in her Claap workspace when she asks the question.